Content that looks professionally designed, stays on brand and is ready to share, produced from a description of what someone wants to communicate, is what one Claude Marketplace listing promises. The listing credits this to a proprietary AI storytelling engine. That engine belongs to Gamma, which the listing presents as an AI content creation platform built for visual communication at scale.